**`org_sso_provisioning_mode_changed`**

`org_sso_provisioning_mode_changed` is the Claude Compliance API activity type for a change to the organization's single sign-on (SSO) provisioning mode. `previous_mode` holds the mode before the change and `new_mode` the mode after it. Both are optional strings that can be null, with values such as "LOGIN_ONLY", "JIT_PERMISSIVE", "JIT_ADVANCED", "SCIM_PERMISSIVE" or "SCIM_ADVANCED". An excerpt from a `GET /v1/compliance/activities` response, with other fields omitted:

```json
{
  "type": "org_sso_provisioning_mode_changed",
  "previous_mode": "LOGIN_ONLY",
  "new_mode": "SCIM_ADVANCED"
}
```